**Q: I'm recording a Linked billing demo video and the org selection screen won't show up for my account. What decides whether it appears?**

The number of Claude Platform organizations that your account belongs to decides it. On the approval page for Linked billing (in beta on the Claude API), **Select an organization** is skipped when you belong to just one. An organization that has only a Claude subscription isn't counted, so one Claude Platform organization plus a subscription-only organization still means no screen.

For your recording, use an account that belongs to several Claude Platform organizations. Such an account can get the screen even when only one of its organizations can link, and in that case the organizations that can't link are listed as well.